**Instruction Text and Example Text Compared: Sections 10.1.2 and 10.1.3**

The clinical-trial-protocol skill in Anthropic's anthropics/healthcare GitHub repository ships FDA-Clinical-Protocol-Template.md, a suggested format for NIH-funded Phase 2 and 3 trials under an Investigational New Drug (IND) or Investigational Device Exemption (IDE) application. The template holds two kinds of text. Instruction text tells the author what to cover and is deleted from the finished protocol. Example text is sample wording to keep, tailor or delete. Two neighboring sections show the difference.

| | 10.1.2 Study Discontinuation and Closure | 10.1.3 Confidentiality and Privacy |
|---|---|---|
| Instruction text | List possible reasons for termination or temporary suspension | Describe protections for participant data (forms, records, samples) and participant privacy |
| Items it names | Principal Investigator decision; sponsor/funder decision; regulatory or other oversight bodies; review of serious, unexpected and related adverse events; noncompliance; futility | Confidentiality procedures; privacy protections; any special data security requirements; record retention per the sponsor's requirements |
| Note on the example | "customize as needed" | "customization will be required to address all aspects that should be included in this section" |

The example text supplies specific commitments. Under 10.1.2, it says a study may resume once concerns about safety, protocol compliance and data quality are addressed and satisfy the sponsor, the Institutional Review Board (IRB) and/or the Food and Drug Administration (FDA).

Under 10.1.3, the sample wording extends confidentiality beyond clinical information to the testing of biological samples and genetic tests. No study information or data goes to an unauthorized third party without the sponsor's prior written approval. The study monitor, other authorized sponsor representatives, and representatives of the IRB, regulatory agencies or the pharmaceutical company supplying study product may inspect the records that the investigator is required to maintain, including medical and pharmacy records.